What can a single session change about its agent in the Claude Managed Agents beta? The model, the system prompt, the tools, the MCP servers and the skills are all adjustable at creation, through fields named `model`, `system`, `tools`, `mcp_servers` and `skills`. The request also has to say which agent the changes apply to, so it supplies that agent's `id`. Adding a `version` picks a particular version as the base; without one, the latest is used. All of these fields sit together in an `agent` object whose `type` is `agent_with_overrides`.